A newcomer who wants to hand a job to Claude for the first time can begin in either of two recommended ways: by choosing an ambitious task that stretches across many steps, files or sources, or by installing a plugin that matches their role. Getting into the right mode takes one selection. On the home page, the mode picker offers Cowork, and choosing it opens Claude Cowork.